Minor problems can be kept from derailing a valuable AI pilot if teams anticipate common challenges and prepare their responses in advance, Anthropic says. Four obstacles rank among the most prevalent. Users may resist or fail to adopt the technology, data may have quality and availability issues, integration with legacy systems may prove complex, and scope may creep. All four are outlined in Anthropic's Enterprise AI Transformation Guide.